The clinical-trial-protocol skill is a Claude Code skill in the healthcare plugin of Anthropic's GitHub repository anthropics/healthcare. It generates preliminary clinical trial protocols for medical devices or drugs, and it ships with a clinical trial protocol template as an asset. That template is stored at `plugins/healthcare/skills/clinical-trial-protocol/assets/FDA-Clinical-Protocol-Template.md`.